**What should I put in the ticket to our IT admin so they can approve the Claude Console for Claude Models on Google Cloud (Anthropic managed)? They asked for an app identifier.**

Give them this client ID:

```text
713353885684-ipfv4m15r2hpjl35kb76napu1lghk3mc.apps.googleusercontent.com
```

An administrator with the **Service Settings** privilege then does the following in the Google Admin console:

1. Open **Security > Access and data control > API controls** and click **Manage App Access**.
2. Under **Configured apps**, click **Configure new app**.
3. Enter the client ID, click **Search**, and click the app in the results.
4. Choose the **Scope** and click **Continue**.
5. Choose the **Access to Google data** and click **Continue**.
6. Review the settings and click **Finish**.

Expect up to 24 hours before the changes take effect.